# Questions and answers about Airbnb Search & Listings, a Desktop Extension for Claude

**I came across something called Airbnb Search & Listings on claude.com. What is it, exactly?**

Airbnb Search & Listings is a Desktop Extension listed among the plugins in the Claude marketplace on claude.com, where its page has an "Add to Claude" button. According to its listing, it does two jobs. The first is searching Airbnb listings with advanced filtering, and the second is retrieving detailed information about individual properties. The listing's one-line summary reads: "Search Airbnb listings with advanced filtering and get detailed property information". The listing also calls it "a comprehensive Desktop Extension for searching Airbnb listings".

**I'm planning a trip with a group and we have a fixed budget. Can the Airbnb extension for Claude narrow results by more than just the city?**

Yes. The marketplace listing for Airbnb Search & Listings names four filters: location, dates, guest count and price range. For a group trip on a set budget, guest count and price range are the two that apply most directly, alongside where and when the group is travelling. Those four are not presented as the whole set, because the listing ends its list of filters with "and more".

**As I understand it, the Airbnb Search & Listings extension only gives you a list of search results, and you have to look up each property yourself. Is that right?**

No, it goes further than a results list. The Airbnb Search & Listings Desktop Extension for Claude also fetches detailed information about specific properties. Its listing on claude.com names four kinds of detail that this includes: amenities, policies, location details and highlights. Someone who has found a promising place can therefore use the same extension to see what the property offers and which policies apply to it.

**I've worked with web-facing tools before, so I assume this Airbnb extension honors robots.txt unless you tell it otherwise. Correct?**

Correct. The Claude marketplace listing for Airbnb Search & Listings states that the extension "Respects robots.txt by default with option to override for testing purposes." A robots.txt file is how a website tells automated clients which of its pages they may access. Left at its default, this Desktop Extension follows that file. An override option exists, and the purpose that the listing gives for it is testing.

**Which tools come with Airbnb Search & Listings?**

There are two. The claude.com listing for the Airbnb Search & Listings Desktop Extension shows these under its Tools heading:

```
airbnb_search
airbnb_listing_details
```

The two names, `airbnb_search` and `airbnb_listing_details`, mirror the two capabilities that the listing describes. One is searching Airbnb listings with filters such as location, dates, guest count and price range. The other is getting details about a specific property, including its amenities, policies, location details and highlights.